**Q: Just cloned anthropics/cwc-workshops and opened `ship-your-first-managed-agent`. Which files matter, and is there a finished version to compare against?**

There is: `solutions/agent.py` is the reference implementation for Anthropic's "Ship Your First Managed Agent" workshop. The file that changes as you work is `agent.py`, which holds the stubs that Claude Code fills in. `check.py` is a headless check of each workshop part against the live API.

Coding agents get their guidance from two files. Claude Code reads `CLAUDE.md`, and `AGENTS.md` has the same instructions for other coding agents. The `skills/` folder contains the two skills (folders of instructions that the agent loads on demand), `incident-triage-runbook` and `postmortem-report`.